**Didn't Microsoft kill off Office telemetry? I ran Office Telemetry Dashboard years ago and figured the log went with it, so I skipped it while troubleshooting Claude for M365.**

The removal covers the dashboard only. Microsoft documents the removal of Office Telemetry Dashboard from Microsoft 365 Apps for enterprise and no longer supports it, but the same Microsoft Learn page says: "Office Telemetry Log isn't being removed and is still available on client devices running Windows." You can therefore still use the log when Office slows down or stops responding with Claude for M365. It can list add-in CPU and runtime error events. Turn on the `EnableLogging` policy first, since nothing is recorded without it, then open `%LOCALAPPDATA%\Microsoft\Office\16.0\Telemetry`.